**Q: How many threads can one Claude Managed Agents session hold? I'd guess finished ones that sit idle stop counting?**

The limit in Claude Managed Agents (beta) is 25 child threads at a time per session, and idle ones do count. A child thread is any session thread other than the primary one, and an idle child keeps its place until you archive it. In Python, with `thread` as the idle thread:

```python
archived = client.beta.sessions.threads.archive(thread.id, session_id=session.id)
```

Three kinds of thread stay outside the 25: the primary thread doesn't count, advisor consultation threads are exempt, and the threads of a workflow run are exempt as well.